**Update Project Tags and its read counterpart**

Update Project Tags is the Claude Admin API endpoint that changes the tags on a single project, and Get Project Tags is the one that reads them. They share a path and differ in HTTP method:

```
POST https://api.anthropic.com/v1/organizations/apps/projects/{claude_project_id}/tags
GET  https://api.anthropic.com/v1/organizations/apps/projects/{claude_project_id}/tags
```

The placeholder `{claude_project_id}` stands for the ID of the project. Both endpoints are in beta, and their beta header is `ce-project-tags-2026-10-09`.